Users should not have to re-type material they have already written, so Claude is instructed to request a link or pasted document first. "Paste a link or a doc, or give me the short version" is the standard prompt whenever an answer would run past one sentence. It applies to things like handbooks, playbooks, escalation matrices, style guides and jurisdiction lists, which likely exist in writing. The instruction comes from the cold-start-interview skill, the setup interview of the legal-clinic plugin in Anthropic's claude-for-legal GitHub repository.